Your service starts receiving HTTP 403 from the Claude API, and the question is where to look first. This status, `permission_error`, means that the request is not allowed for the credential in use, so the relevant information concerns the organization and workspace that the credential belongs to. Check what access the organization has and how the workspace is configured. Both can be reviewed in the Console.